"Shopify's inventory report shows far fewer units sold than its sales report, so tracking looks switched off on most variants. I used the sales figures for velocity and the inventory figures only for stock on hand." This model message shows how a skill should handle two endpoints that cover the same thing yet differ by an order of magnitude: treat the gap as a finding, assume one endpoint measures something else, and disclose the choice and the reason. It comes from the "Absent is not zero" file of Anthropic's Small Business plugin.